**Why the old diagnostics route stayed after the support-desk as-tool run**

Keeping the branch identical to the code that had been scored (commit 52251d4) was the reason the person in Anthropic's single-agent-loop-kit support-desk as-tool run asked to leave the old delegate route to `diagnostics` in place. The work also stayed off `main`, unmerged. Their decision, dated 2026-10-09, came after four-rep reruns of t01 and t10 recorded as `baseline-t01-t10` and `v1-t01-t10`, and it was to keep the change that calls `diagnostics` as a tool, variant `v1`.